An engineering manager at a media company spent two years building a routine for reviewing code and sorting security alerts. When a colleague suggests adding an AI tool, her worry is that everything would have to be torn down and rebuilt.

The colleague's suggestion is Claude Security, Anthropic's product that scans a codebase, validates each finding before it reaches the team, and generates a targeted patch to work through in Claude Code. According to Anthropic, teams are slotting Claude Security into workflows they already have "without ripping anything out." Anthropic names three kinds: AppSec (application security) review, triage, and detection.

By that account, her review and alert-sorting routine is the kind of workflow that teams keep while adding the product. Anthropic's on-demand webinar "Claude Security: Putting Claude to Work for Defenders" covers how teams do this under the topic "Where it fits in your stack".